**We stream Claude's thinking into a side panel, and our designer wants to title it "Claude's unedited thoughts." I'm fairly new to this API. Is that label accurate?**

That title would be inaccurate. When an application streams thinking from the Claude API, as Anthropic's "Streaming thinking summaries" example does, it shows a summary and not the raw thinking. A different model writes the summary from Claude's full thinking, and the summary keeps the key ideas. A label such as "Reasoning summary" describes the panel correctly.

Changing settings won't reveal the original text, since no `display` value returns the raw thinking. In the rare case that you need it, contact Anthropic sales at sales@anthropic.com. Billing covers the full thinking with any `display` value, even though your panel shows only the summary.